**Two kinds of question, no need to pick one**

Ngozi runs the knowledge base for a university's facilities office. Some staff ask broad things such as "what should I do about a cold classroom", while others paste a ticket number. Her developer asks which group the new Claude-based assistant should favor.

Neither group has to lose. The Claude Academy course "Building with the Claude API" explains that the two search methods in a RAG (retrieval-augmented generation) pipeline have complementary strengths. Semantic search understands context and meaning, which serves the broad question. Lexical search, for example with the BM25 algorithm, ensures that exact term matches aren't missed, which serves the ticket number.

Combining them creates a more robust search system that handles both conceptual queries and specific lookups. The developer sends every question to both searches in parallel and merges the results.